# Where should the search query go? Three cases

Web access on a self-hosted Claude Managed Agents server begins disabled: `web_search` and `web_fetch` do nothing until an operator turns them on. Enabled, they search and read pages through the inference provider, and a query or URL can carry session text to the provider's search service and to the sites being read. That routing settles most choices, as three cases show.

**A coding agent that needs current library documentation.** Reading current documentation is one of the jobs that the built-in tools are meant for, along with researching a topic. If sending queries through the provider is acceptable, enable the tools.

**An agent arriving from the hosted service.** It searched the web there, and its users expect the same behavior. Turning on web tools lets it keep its web access after the move, under the same condition about where queries go.

**An operator who must keep queries and URLs under their own control.** The built-in tools don't fit, because the provider runs them. This operator gives agents web access through their own MCP server instead.

A server that offers both MCP tools and `web_fetch` has one more rule to observe. A URL that appears only in an MCP tool result can't be fetched by `web_fetch`, and neither can one found only in a file or a system prompt. The tool takes URLs from user messages, custom tool results, search results and fetched pages, so such a link must be sent in a user message.